No drug or biologic escapes the IND (Investigational New Drug) requirement, since the nonsignificant-risk (NSR) exemption that exists on the device side has no equivalent for them. Whether a product is a new chemical entity (NCE) changes its exclusivity and the data it needs, protocol design must follow ICH guidelines, and the choice of regulatory pathway governs everything else. These statements come from the notes for Claude in the research step of clinical-trial-protocol, a skill in Anthropic's anthropics/healthcare GitHub repository.